**`claude-md-or-agents-md`: the default mode**

`claude-md-or-agents-md` is the default value of `instructionFiles` in Claude Code's agents-md plugin. It applies to a project that has no instruction files of its own, and gives that project its `AGENTS.md` files instead, loaded exactly where and how `CLAUDE.md` would be. Each `AGENTS.md` and `.claude/AGENTS.md` found from the root down to the working directory joins the instruction files the engine renders. In addition, a `Read` under a subdirectory attaches that directory's `AGENTS.md`, unless a `CLAUDE.md` in that directory claims it.